Back from a week in trial, an insurance company's staff attorney is catching up on a deposition that took place the previous Tuesday. She enters the earlier date for it and asks what the portfolio overview will show afterward. The `/matter-update` skill in Anthropic's litigation-legal plugin (repository anthropics/claude-for-legal) keeps one row per matter in this log:

```
~/.claude/plugins/config/claude-for-legal/litigation-legal/matters/_log.yaml
```

An update does two things there. It applies any field changes, and it sets `last_updated: [today]`, or the event date if the user overrode the date. The skill notes that the log tracks when the record was last touched. Because she overrode the default with last Tuesday, `last_updated` takes that event date; had she kept the default, it would be today's date.